**Does `JsonMissing.of()` let me leave out any required field on a Messages request in the Anthropic Java SDK?**

Only some of them. `JsonMissing.of()`, from `com.anthropic.core.JsonMissing`, is the value you pass to a builder method to forcibly omit a required parameter that would otherwise make `build()` throw `IllegalStateException`. On a Messages request, the result depends on the field and on the method you call:

- Omitting `model` causes an exception from both `create()` and `createStreaming()`.
- Dropping `maxTokens` has the same effect on both methods.
- Leaving out `messages` makes `createStreaming()` throw, whereas `create()` gets an error back from the API.

So `.messages(JsonMissing.of())` combined with the non-streaming `create()` call is the case among these three fields where the omission reaches the API.